One channel may want Claude to speak only when tagged, while another may want it to act on its own. Each channel can have its own answer, and the way to adjust it is to ask Claude in that channel, provided an admin has not locked the choice. This is Claude Tag's per-channel setting for how proactive Claude is.